Which control cuts down Claude's thinking best, a prompt or the effort level, depends on the model. For a developer who finds that Claude Sonnet 5.6 reasons more than needed, order matters: begin by setting the Claude API's `effort` parameter to `low`. Prompting comes afterward, for any further reduction, and the prompt to add is the one tested on Claude Sonnet 5.6 itself.